**Global, all-plan access to internet search in Claude**

Availability worldwide and on every Claude plan was what Anthropic reported on May 27, 2025. Its note read: "Web search is now available globally on all Claude plans." This widened the access offered at the March 20, 2025 launch, when only paid U.S. users had the feature preview and Anthropic had said free-plan support and more countries would follow. The feature in question is Claude's web search.